A genealogy assistant reads online archive pages, clicks through record sites and condenses long research chats. Its developer tracks each capability in a notes file with one yes-or-no column for data handling.

The Claude API needs two columns, because zero data retention (ZDR, both Legacy ZDR and the beta EFS ZDR) and HIPAA readiness are separate arrangements. In the Messages API, seven platform features are ZDR eligible but not HIPAA eligible:

- Advisor tool
- Browser use tool
- Thinking titles
- Threshold compaction
- Tool search tool
- Web fetch tool (from `web_fetch_20260209` onward, ZDR eligible only with dynamic filtering off)
- Cache diagnostics, rated "Yes (qualified)" because a small fingerprint is kept briefly

For Legacy ZDR, eligibility extends to a Covered Model (one that otherwise requires 30-day retention) only if the organization qualifies. An organization with HIPAA readiness enabled should not send protected health information through these seven.